**Q: Max dimensions for graphics elements in Claude Code mods? I need numbers for `Raster`, `Image`, `Svg`, and `Shader`.**

Each of these elements has its own size limit:

| Element | Limit |
| :- | :- |
| One `Raster` | 512 columns and 256 rows |
| One `Image` | 255 columns and 255 rows |
| One `Svg`'s `source` | 131,072 characters |
| A `Shader`'s `values` | Eight numbers |

These apply to a single element. The tree that a `ui.render` hook returns has totals as well: 262,144 `Raster` cells, counting each `Raster`'s `columns` times its `rows`, and 2 MiB of PNG or RGBA bytes across all `Image`s. A full 512 by 256 `Raster` uses 131,072 cells, which is half of the tree's cell total.